Typed arguments and an action-specific hook give a harness (the developer code that handles Claude's tool calls) something to work with. It can intercept a call, put a gate in front of it, display it in the interface, or audit it. A bash tool supplies only a command string, so an agent on the Claude API gains these abilities by moving the action into a dedicated tool, such as `send_email` or `edit`.